An agency builds chat assistants for its clients. Marek adds a new client's assistant to an existing workspace, and its very first call comes back with HTTP 400 while other clients' assistants keep working.

In the response from the Claude API's Messages API (`POST /v1/messages`), `error.details.error_code` reads `human_review_exemption_not_approved`. Human review is off for this request, and Anthropic has not approved that. The approval is checked for the user profile that the request names. If no profile is named or attached to the workspace, it is checked for the organization.

Marek can resolve this by naming an approved user profile; the `anthropic-user-profile-id` header carries the profile ID that a request is attributed to. Alternatively, he can use a workspace where human review is on, or contact Anthropic support.